Three months after an IT director at a construction firm installed a new AI tool for the office staff, the software works fine and almost nobody opens it. He asks what he missed. Anthropic's Enterprise AI Transformation Guide argues that technical solutions alone cannot drive transformation, because people and processes must evolve alongside the implementations. It observes that organizations treating change management as an afterthought often struggle with adoption, which matches his situation. The guide's approach puts the human side into the plan from the start. It says successful change management begins with assembling a steering committee that represents critical business functions and decision-making authority, and it recommends identifying and empowering change champions at every organizational level, giving them additional training, direct access to leadership, and recognition.